**Creating a project in Claude Cowork**

**New project** is the command that creates a Claude Cowork project, a workspace tied to a specific stream of work. Click **Projects** in the sidebar, then **New project**, and choose a starting option: from scratch, from an existing folder on the computer, or from an existing project. The working folder, instructions and connectors of the project can be changed at any time.